# Timeline: One `messages` Array Through a Mode Switch (Python, Claude Fable 5.1)

A weather kiosk on the Claude API starts in "today" mode and later moves to "trip planning" mode. It uses mid-conversation tool changes (beta) with the header `mid-conversation-tool-changes-2026-07-01`, which adds tools by reference only.

**Before the first turn.** Every tool the kiosk might later reference is declared now, because a `tool_reference` cannot bring in a tool missing from `tools[]`.

```python
tools = [
    {"name": "get_weather", "description": "Get weather",
     "input_schema": {"type": "object", "properties": {"city": {"type": "string"}}}},
    {"name": "get_forecast", "description": "Get 5-day forecast",
     "input_schema": {"type": "object", "properties": {"city": {"type": "string"}}},
     "defer_loading": True},
]
```

**Today mode.** `get_weather` has just a name, description and schema, so it is visible. The extra `"defer_loading": True` keeps `get_forecast` known to the request yet absent from the context of Claude Fable 5.1.

**The switch to planning.** The kiosk appends the user's message and then a system message that surfaces the deferred tool:

```python
messages.append({"role": "user", "content": "Plan my week in Oslo."})
messages.append({"role": "system", "content": [
    {"type": "tool_addition", "tool": {"type": "tool_reference", "name": "get_forecast"}},
]})
```

**Planning ends.** After the next user message, the kiosk withdraws the tool:

```python
messages.append({"role": "user", "content": "Back to today's weather."})
messages.append({"role": "system", "content": [
    {"type": "tool_removal", "tool": {"type": "tool_reference", "name": "get_forecast"}},
]})
```

A removal has two legal positions: last in `messages`, or immediately ahead of an assistant message. This one is last when sent, and once the reply is appended it precedes an assistant message.

**Throughout.** `tools` was never touched. An edit would have altered the very front of the prompt prefix and invalidated the entire cache, whereas appended system messages leave the cached prefix intact.